**Following new biology and health research before peer review with Claude**

Researchers who want to see new findings months ahead of traditional peer-reviewed publication can have Claude look through preprints, the manuscripts that scientists post before formal publication. Claude can find them, pull them up and write summaries, drawing on both the bioRxiv server and the medRxiv server. The feature that provides this access is the bioRxiv connector, which depends on Claude's support for remote connectors.